# A Session's Video, Step by Step, with the Zoom Video SDK Canvas API

This timeline follows the Windows video-rendering example in the Zoom plugin from Anthropic's knowledge-work-plugins repository. It uses the Canvas API, through which the Zoom Video SDK draws video straight into an application's window. For standard video applications, the example names this the recommended approach.

**Before the session.** The helper class `VideoCanvasManager` is declared in `VideoCanvasManager.h`, a header that includes `windows.h` and `"zoom_video_sdk_interface.h"` and uses the `USING_ZOOM_VIDEO_SDK_NAMESPACE` macro. An instance is built from a parent `HWND` (a Windows window handle) and an `IZoomVideoSDK*`.

**At `onSessionJoin`.** The flow calls for subscribing to self video, the local user's own picture. The class offers `SubscribeToSelf()` for self video and keeps it in dedicated members, the `HWND` named `m_selfVideoWindow` and the `IZoomVideoSDKCanvas*` named `m_selfCanvas`.

**At `onUserVideoStatusChanged`.** Remote video is subscribed here, on the condition that it is on. `SubscribeToUser(user)` and `UnsubscribeFromUser(user)` are the class's methods for remote users. Those users live in two `std::map` members rather than single fields: `m_userWindows` links each `IZoomVideoSDKUser*` to an `HWND`, and `m_userCanvases` links the same key to an `IZoomVideoSDKCanvas*`.

**At `onUserLeave`.** The application unsubscribes and cleans up.

Two public methods round out the class. The header lists `UnsubscribeAll()` under cleanup and `UpdateLayout()` under layout.